A solo developer makes a tool on the Claude API that drafts release notes from commit lists. Short on time, he had a model generate all the expected answers, and his script scores new drafts by text similarity to them. Drafts he likes score poorly when phrased differently.

With model-generated references, similarity scoring rewards imitating the model that wrote them. Two remedies fit this eval. The preferred one changes the grader: use a rubric, which scores a draft against stated criteria, or a pairwise judge, which compares two drafts, in place of reference similarity. The alternative is to have a human verify a sample of the references first.

For release notes, a rubric could ask whether each user-facing change is covered. If the eval is comparing model A with model B, A's outputs must never serve as the references.